A scheduled job with nobody at the keyboard can still hold a short-lived token for managing a Claude Console organization, provided its platform has an identity provider. In that case an admin creates a federation rule that grants the `org:admin` scope, and the job gets its token by that path. The mechanism is named Workload Identity Federation, or WIF. Signing in through the `ant` CLI serves a different caller, namely a human working in a terminal.